**Growing the Postgres pool when a Claude apps gateway enforces spend limits**

Turning on spend limits adds database work to a Claude apps gateway, since each inference request then triggers a few operations against PostgreSQL. Out of the box, a gateway replica pools `5` connections, and the figure applies per replica, not to the deployment as a whole. If the database is dedicated to the gateway and under load, a larger pool is appropriate, up to the bound given in the "Size the connection pool" guidance. The setting to change is `store.max_connections` in `gateway.yaml`.